A team behind a help-desk product has tested its customer sign-in flow with callbacks on a separate company domain, and now wants any eligible customer to link an organization and be charged for Claude usage. Their Linked billing app (Claude Platform OAuth, beta) has two checks to pass before publishing.

First, client authentication must be set up; publishing is blocked until it is. Second, each redirect URI has to be on the homepage's hostname, minus any leading `www.`, or on a subdomain of it. With a homepage at `https://www.example.com`, redirect URIs on `example.com` or `auth.example.com` fit.

The domain rules allow exceptions. Redirect URIs on `localhost`, `127.0.0.1` or `[::1]` needn't match, and neither do others when the organization's already-proven domains cover the homepage and every non-local redirect URI. Otherwise the team moves its callbacks under the homepage's domain.